To prepare for calling Claude from Python, the Claude Cookbook's Text to SQL guide of September 23, 2024 first places the API key in the `ANTHROPIC_API_KEY` environment variable. It builds the client only afterwards and passes no key to the constructor.

```python
import os
from anthropic import Anthropic

# Set your Claude API key
os.environ["ANTHROPIC_API_KEY"] = "YOUR_ANTHROPIC_API_KEY"

# Initialize the Anthropic client
client = Anthropic()
MODEL_NAME = "claude-sonnet-5-5"
```

The model for the guide is `claude-sonnet-5-5`, held in `MODEL_NAME`, and the client class is `Anthropic` from the `anthropic` package.